**Q: We suspect our Claude API pipeline uses a bigger model than the job needs. Swapping to a faster model guarantees faster tasks, doesn't it?**

No. A faster model isn't automatically a faster task, and time per completed task is the thing you are trying to cut. When the model is larger than the task needs, sweep model and effort together: try combinations of the two on your project's eval and compare time and quality for each.

Plan for the switch as well. Moving to another Claude model is a migration, so count that work when you decide whether the measured gain justifies the change.